**Q: My chunk summaries of a sublease are already structured. Can the final merging prompt to Claude skip the format instructions?**

The Claude Cookbook guide "Summarization with Claude" (August 7, 2024) keeps them. In its Python meta-summarization example, where chunk summaries are combined into one, the final prompt to `claude-sonnet-5-5` repeats the same six sections used for the chunks: parties involved, property details, term and rent, responsibilities, consent and notices, and special provisions. It asks for bullet points nested within an XML header for each section and gives this sample:

```
<parties involved>
- Sublessor: [Name]
// Add more details as needed
</parties involved>
```

The prompt also covers gaps: any information that the document does not explicitly state is to be noted as "Not specified".